**How a denied custom tool call can still run**

A denied call, or one waiting for approval, can execute anyway if the application running the tool ignores the call's outcome. The risk exists for custom tools in Claude Managed Agents (beta), which your own code executes. Outdated tool runners and environment workers can likewise execute denied calls. Two steps therefore come first: move to the latest SDK version, and have your application act on `evaluated_permission` for every call. After both, add a `permission_policy` to the custom tool.